**An endpoint that never gets called**

Gabriel built the usage endpoint on his hospital supplier's LLM gateway so that staff could see their allowances in Claude Desktop. His logs show calls from some laptops and none from the warehouse team, who were given a fixed key.

Whether Claude Desktop shows gateway limits depends on how each user authenticates:

- **Single sign-on with the identity provider, or a credential helper**: requires Claude Desktop 19.56994.0 or later.
- **Sign-in that the gateway runs itself**: the near-limit notice above the message box requires 19.56994.0 or later, while earlier versions show the limits under **Settings > Usage**.
- **A static API key, or the `x-api-key` auth scheme**: Claude Desktop doesn't request the limits.

The warehouse team falls under the last case. Moving them to single sign-on on 19.56994.0 or later would let the app request their limits.